**Claude Science results need checking**

Claude Science adds tools for scientific research to Claude. With it turned on, Claude can clean raw data, write and run analysis code, and make figures for a paper. Claude can make mistakes in this work, so a user should check the results before relying on them in research, in a publication, or in a decision. Ways to check include asking Claude how a number or figure was made and running the Reviewer, which has Claude check its own work after it has run code with Claude Science.